**Spend cap requirements before a Linked billing app is live**

The spend cap on a Linked billing app sets the most that the app can bill a given customer each month, and the approval page words it as a monthly spend limit. Three conditions hold while the app is in testing, in review, or not approved. A cap is mandatory on the approval page, the amount field opens at $50 USD, and nothing above $50 USD can be set. Linked billing is part of Claude Platform OAuth, a beta service.